A job board tags every new posting with a seniority level. Each Claude API call carries the same long instructions and worked examples, followed by one posting. The developer turned on caching by marking the last block of the prompt, and now every call writes to the cache while none reads from it.

Prompt caching keys an entry on the exact bytes up to a `cache_control` breakpoint. With the marker after the posting, those bytes differ on each request, so every call creates a distinct entry that is never read. When requests share a fixed preamble (few-shot examples, retrieved docs or instructions) and differ in the final question, the breakpoint belongs at the end of the shared portion.

```json
"messages": [{"role": "user", "content": [
  {"type": "text", "text": "<instructions and examples>", "cache_control": {"type": "ephemeral"}},
  {"type": "text", "text": "<this posting>"}
]}]
```

Later calls can then read the preamble from the cache.